To take a CA certificate out of the set that Anthropic trusts for a tunnel, a developer sends a POST request to `/v1/tunnels/{tunnel_id}/certificates/{certificate_id}/archive` with the header `anthropic-beta: mcp-tunnels-2026-06-22`. That header is mandatory, since the route belongs to the Claude API's Tunnels API, which is still in research preview and can be altered with no deprecation period. The name of this route is Archive Tunnel Certificate.